New kinds of actor can be added by Anthropic to Claude Academy enrollments, so a Claude Enterprise integration shouldn't read a member's ID or email address from an Admin API course record without a check. The guard is a comparison of `actor.type` with `user_actor`, done before touching the actor's other fields. This Python SDK loop skips any other type:

```python
client = anthropic.Anthropic()

for enrollment in client.organization.academy.enrollments.list(
    order_by="updated_at", order="asc", limit=1000
):
    if enrollment.actor.type != "user_actor":
        continue
    print(enrollment.actor.email_address, enrollment.course_title)
```